An organization can have Anthropic write inference data to a bucket in the organization's own cloud account. The data comes from every workspace to which the storage has been attached. This feature is called External Storage. In Terraform, such a bucket is represented by the `anthropic_beta_external_storage` data source of the Anthropic Terraform provider, a public beta installed from `anthropics/anthropic`.